Adding locations to protection, then pausing, resuming or removing that protection, are four actions with their own tools in a Claude marketplace plugin. They are `addLocationsToFalconGuard`, `pauseFalconGuardProtection`, `resumeFalconGuardProtection` and `removeFalconGuardProtection`. Reports are covered by `listLocalFalconGuardReports`, which lists them, and `getLocalFalconGuardReport`, which retrieves one. Together these make up the listed Falcon Guard tools of the Local Falcon plugin.